A tech lead, Ravi, keeps a sticky note of house rules he pastes into every Claude Code session: staging deploys are fine, migrations need care, and code never goes to outside review services. He'd like auto mode's classifier, which reviews tool calls, to apply them itself.

Three settings fields extend its built-in rules, each an array of prose descriptions read as natural-language rules. `autoMode.hard_deny` lists actions to block even when the user asks for them, `autoMode.soft_deny` lists destructive actions that user intent can clear, and `autoMode.allow` lists exceptions to soft block rules. Each list needs `"$defaults"` to keep the built-in rules.

```json
{
  "autoMode": {
    "allow": ["$defaults", "Deploying to the staging namespace is allowed: staging is isolated from production and resets nightly"],
    "soft_deny": ["$defaults", "Never run database migrations outside the migrations CLI, even against dev databases"],
    "hard_deny": ["$defaults", "Never send repository contents to third-party code-review APIs"]
  }
}
```

For tool-pattern-based hard blocks that run before the classifier, Ravi uses `permissions.deny` instead.